To stop receiving notifications from a `subscriptions/listen` subscription, a Model Context Protocol (MCP) client following specification version 2026-07-28 acts according to its transport. An HTTP client closes the SSE stream. A stdio client, whose subscriptions all share one channel, sends a message that refers to the request ID of the original `subscriptions/listen` request. That message is `notifications/cancelled`.